# Code review: a Claude call written with the Anthropic SDK for PHP

A teammate submitted this snippet, which asks Claude for a bakery tagline using the Anthropic SDK for PHP. The variable `$client` is an instance of `Anthropic\Client` created earlier in the file.

```php
use Anthropic\Messages\Model;

$message = $client->messages->create(
  maxTokens: 1024,
  messages: [['role' => 'user', 'content' => 'Write a tagline for a bakery']],
  model: Model::CLAUDE_OPUS_5_6,
);

var_dump($message->content);
```

**Method and argument names: approved.** Sending a message in this SDK means calling `$client->messages->create()`, and the submission does so with named arguments. The spelling `maxTokens` is right, because the PHP SDK writes its argument names in camelCase. The `messages` and `model` arguments accompany it, as expected.

**Shape of `messages`: approved.** I checked the double brackets closely. The argument is a list of associative arrays, so even a single message sits inside an outer array. The inner array carries the two keys `role` and `content`.

**Choice of `model` value: approved.** The SDK supplies model constants on the class `Anthropic\Messages\Model`, and `Model::CLAUDE_OPUS_5_6` is one of them. The `use` line imports the class from that namespace, which lets the short form `Model::` resolve.

**Reading the result: approved, with a note.** The object returned by `create()` is the message, and Claude's reply lives in its `content` property. The author correctly reads `$message->content`. Since `var_dump` prints the value for inspection, I would ask whether that line is meant to stay once the tagline is shown on a page.